With a long stock report nearly finished, a production assistant is asked to proofread it and wants a definite list of errors to hunt for. The initiating-coverage skill in the equity-research plugin of Anthropic's anthropics/financial-services repository provides one under Writing Quality in its quality checklist for initiation reports. There are six accuracy checks:

- No typos in the ticker symbol
- No typos in the company name
- All dates accurate
- All calculations verified
- Charts match their text descriptions
- All numbers properly formatted ($ signs, % signs, commas)

The list goes beyond spelling. The assistant also has to compare each chart with what the text says about it and confirm that the calculations have been verified before the report is delivered.